**My instinct is to rotate every credential before upgrading self-hosted Claude Managed Agents. Any exceptions? We have the egress gateway deployed.**

There is one. With the egress gateway, sandbox code could read `environment_variable` credentials whose value contains `%25` or ends in `%2`. Look through your credentials for those two patterns now, but hold off on replacing them until you have upgraded every egress gateway. A replacement put in place earlier could be exposed too.

Don't let them drop off the list once the upgrade is done. A value that an earlier release exposed remains valid until you replace it, so change each matching credential after the last gateway is upgraded.